**Can Claude replace my regexes for parsing inbound lead emails?**

*People write these messages however they like, and I need one tidy record per email.*

Structured outputs fit this job: you send a prompt asking Claude to extract the key information, plus a JSON schema in `output_config.format` for the response to follow.

```json
{
  "type": "object",
  "properties": {
    "name": {"type": "string"},
    "email": {"type": "string"},
    "plan_interest": {"type": "string"},
    "demo_requested": {"type": "boolean"}
  },
  "required": ["name", "email", "plan_interest", "demo_requested"],
  "additionalProperties": false
}
```

All four properties are required and extras are disallowed, so the JSON has exactly those four keys. Given an email in which John Smith shows interest in the Enterprise plan and asks for a demo, an example run on `claude-opus-5-6` returned:

```json
{"name":"John Smith","email":"john@example.com","plan_interest":"Enterprise","demo_requested":true}
```